The front-end lead of an event-ticketing product wants to get the app registered today, so that work on "organizers pay for their own AI usage" can begin. The infrastructure engineer who knows how the servers get their tokens is away until Monday.

Registration doesn't have to wait. When an Admin creates an OAuth app in the Claude Console for Linked billing (the beta Claude API feature where customers pay through their own Claude organization), two screens can be postponed. At the client authentication prompt, the Admin clicks **Skip for now**. On the **API authentication** screen, **Skip for now** appears again.

The Console then creates the app, and both groups of settings can be filled in later. Until they are, the app's page shows a warning about what to set up next.